A streaming service's reliability engineer prepares for a launch weekend. He wants to promote a new package of repositories and credentials to be the one Claude uses for on-call work, but claude.ai refuses the change.

These packages are Claude Tag Bundles, and the refusal comes from Claude Tag read-only mode. While the mode is on, turning a Bundle into the on-call Bundle is refused, and so is turning it back into a normal one. Organization owners get the same refusal.

The existing on-call Bundle is still movable. People can attach, detach, and delete it wherever it's attached, and the same freedom applies to a channel's own Bundle. The engineer can therefore attach the current on-call Bundle to a launch channel without turning the mode off. The Claude Tag API is in beta, for Claude Enterprise organizations only.